**When an Admin API key is not enough**

Holding an Admin API key does not let someone disable a federation rule for a workspace in the Claude API. That operation calls for an OAuth access token whose scope is `org:admin`, issued either by running `ant auth login --scope org:admin` or by a workload identity federation rule. The endpoint with this requirement is the beta Remove Federation Rule Workspace, reached at `DELETE /v1/organizations/federation_rules/{federation_rule_id}/workspaces/{workspace_id}`.